While reading logs for an HVAC installer's parts-lookup tool, a developer notices that one usage number in the Claude API responses never moves. Request after request, all sharing one large catalog at the top, `cache_read_input_tokens` is zero.

That zero means the quick health check for prompt caching, the reuse of a stored prompt prefix, has failed. A healthy setup passes three tests:

- Cache breakpoints are set.
- The cached prefix contains no dynamic content.
- `cache_read_input_tokens` is nonzero in responses.

With the third test failing, the first two are the places to look. The developer confirms that breakpoints exist, then searches the prefix for anything that changes per request and finds the installer's current job number pasted above the catalog. Moving it out of the cached prefix is the fix. Cost measurements taken before that point cannot be trusted as accurate.